**Anatomy of a toolset entry: where each setting lives in a Ruby Managed Agents definition**

An agent in Claude Managed Agents receives its tools through the `tools:` argument of `client.beta.agents.create`. The toolset entry of type `agent_toolset_20260401` has two places for settings, and knowing which is which settles most edits. Consider a complete minimal agent:

```ruby
agent = client.beta.agents.create(
  name: "Coding Assistant",
  model: :"claude-opus-5-6",
  system_: "You are a helpful coding assistant.",
  tools: [
    {
      type: "agent_toolset_20260401",
      default_config: {permission_policy: {type: "auto"}},
      configs: [
        {name: "web_fetch", enabled: false},
        {name: "web_search", enabled: false}
      ]
    }
  ]
)
```

**Outside the toolset.** `model:` is given here as the Symbol `:"claude-opus-5-6"`. The system prompt uses `system_:`; the Ruby SDK adds the underscore to avoid shadowing `Kernel#system`.

**`default_config`.** This hash carries the permission policy. The value `auto` has a consequence for application code: a tool call may pause for approval, and the event-streaming loop has to answer it, with `deny` when the run is unattended and never with a blanket `allow`.

**`configs`.** This array addresses single tools by `name`. Both entries above disable a web tool.

Suppose the job description changes from "help with coding" to "look up the current release notes of our dependencies online and summarize them". The job now states a need for the web, so the web tools may be turned on, and only the `configs` entries change:

```ruby
configs: [
  {name: "web_fetch", enabled: true},
  {name: "web_search", enabled: true}
]
```

Had the description merely become broader, such as "assist with whatever comes up", both entries would keep `enabled: false`, because an open-ended job is not a stated need for the web. The developer would then explain to the user that flipping `enabled` to true switches a tool on.